**Telling who said what in a transcript**

A training coordinator's developer, Ben, prints Claude conversations as readable transcripts. He labels speakers by position, marking odd messages as the person and even messages as Claude. When he flips the sort order to newest-first, the labels come out wrong.

No guessing is needed. Each entry in `chat_messages` returned by the Claude Compliance API's Get chat messages endpoint (`GET /v1/compliance/apps/chats/{claude_chat_id}/messages`) has a `role` field that identifies the sender. It takes exactly two values, `"user"` and `"assistant"`. In Python, on the parsed response `chat`:

```python
names = {"user": "Person", "assistant": "Claude"}
for message in chat["chat_messages"]:
    print(names[message["role"]], message["created_at"])
```

Because the label comes from the message itself, it stays correct whether Ben requests `order=asc` (the default, oldest-first) or `order=desc`. Tool calls and results are blocks inside a message's `content`, not additional roles.